**Is a delete in the store final while an agent is working?**

*Suppose I remove an outdated memory directly from a store that a running session has attached as `read_write`. I assume it's gone for good. We use Claude Managed Agents with our own sandboxes.*

Not necessarily. Each self-hosted sandbox (beta) holds a local file for that memory, and your worker syncs it with the store. If the agent changed that file since the previous sync, your deletion and its change form a conflict, because a deletion counts as a change. At the next sync the worker creates the memory again from the agent's file, and your deletion is undone.

Of the three conflict outcomes for `access: "read_write"` stores, this is the one in which the sandbox's content is kept.